To see which trademark, patent and other IP deadlines fall in the next 90 days, a user of Anthropic's claude-for-legal repository runs the report mode of the ip-legal plugin's portfolio skill. Ninety days is the default, and 30, 60 or 180 can be requested instead. Stored dates are not trusted on their own: the skill tells Claude to recompute each asset's deadlines first. The command for this mode, called Mode 2, has the following form:

```
/ip-legal:portfolio --report [--days 30|60|90|180]
```